No rewriting of agent entries is needed when a Claude Managed Agents (beta) agent leaves the `coordinator` type. Each entry is copied as it stands into the new block's list of callable agents, and any advisor model is named alongside it, all in a single update:

```json
{"multiagent": {"type": "multiagent_20261001", "subagents": {"type": "enabled", "predefined_agents": [{"type": "agent", "id": "agent_01HqR2k7vXbZ9mNpL3wYcT"}]}, "advisor": {"type": "enabled", "model": "claude-opus-5-6"}}}
```

The update replaces the stored block, so whatever is missing falls to its default, which also turns on workflow runs and self-defined subagents here. The destination type, `multiagent_20261001`, is unavailable on Amazon Bedrock.